The docx-js.md tutorial, part of the docx skill in Anthropic's Resume Generator demo, assumes that the `docx` library is already installed globally. If the library is missing, the tutorial gives this command:

```bash
npm install -g docx
```

Its classes are then imported with `require('docx')`. The imports shown include `Document`, `Packer`, `Paragraph`, `TextRun`, `Table`, `ImageRun`, `Header`, `Footer`, `AlignmentType` and `HeadingLevel`.

```javascript
const { Document, Packer, Paragraph, TextRun, Table, ImageRun,
        Header, Footer, AlignmentType, HeadingLevel } = require('docx');
```